Update Session Resource (Claude API, Managed Agents beta) can be called with curl to rotate the token of a `github_repository` resource, the only type that currently supports rotation. The API key goes in the `Authorization: Bearer` header, and the new repository token goes in the JSON body.

```bash
curl https://api.anthropic.com/v1/sessions/$SESSION_ID/resources/$RESOURCE_ID \
    -H 'Content-Type: application/json' \
    -H 'anthropic-version: 2026-10-21' \
    -H 'anthropic-beta: managed-agents-2026-04-01' \
    -H "Authorization: Bearer $ANTHROPIC_API_KEY" \
    -d '{
          "authorization_token": "ghp_exampletoken"
        }'
```